**How a resumed Amazon Bedrock conversation can reach another provider**

A conversation that ran entirely on Amazon Bedrock can still end up elsewhere once it is on a user's device. Any other Claude Code session there, in a terminal or in Claude Desktop, is able to read it using its own provider or sign-in. The readable content also grows: turns added later in a terminal on the host arrive without a check. The cause is the local copy, kept in step with the host's file, that `/resume` creates in Claude Desktop 6.28899.6 or later for sessions saved on Linux or macOS SSH hosts.